A team shipping a code-review bot has fifteen volunteers eager to try connecting their organizations before release. One developer also entered himself as `name+test@example.com` to keep things tidy, and the approval page refused him when he used his Claude account, whose address is `name@example.com`.

Both situations run into the rules of the **Test users** list on a Linked billing app, the Claude Platform OAuth beta feature that bills requests to linked organizations. The list names who can link before the app is live, and it holds up to 10 people, so the team must pick ten at most.

Each entry must also match the Claude account's address exactly, ignoring only letter case. `Name@Example.com` would match his account, but `name+test@example.com` counts as a different address. He should replace the entry with `name@example.com` and click **Save changes**.